A plugin's `CLAUDE.md` file in Anthropic's Claude for Legal repository holds its shared guardrails alongside the practice profile. The contributing guide names these guardrails:

- "Scaffolding, not blinders"
- source-tag discipline
- "verify user-stated legal facts"
- premise verification
- destination check
- cross-skill severity floor
- pre-flight citation banner

Together they make up the wide, plugin-level safety net, meant to catch what an individual skill's `SKILL.md` missed.